The `pre-meeting` skill in the Claude for Financial Advisors plugin tells Claude, once an advisor has named which overlapping system is a household's book of record, to offer a way to save that choice. The line offered is: "For the [household] household, treat [system] as the book of record for [data type]. Don't ask me to choose again for this household." The advisor pastes it into Settings → General → Instructions for Claude. Claude can't write those settings, so it never offers to save the line itself or claims it has.